Dalia maintains an invoicing app on a server that still runs Ruby 3.0, and she wants to call Claude from it. Before writing any integration code, she checks whether her interpreter is new enough for Anthropic's Ruby library.

It is not. The Anthropic Ruby SDK (anthropic-sdk-ruby) raised its minimum supported Ruby version to 3.1 in version 0.1.0-alpha.1, released on 2025-04-08. Ruby 3.1 was then the oldest non-EOL version, meaning the oldest release that had not reached end of life. The bump was listed as a breaking change, so Ruby 3.0 fell below the supported floor from that alpha release.

Dalia's first task is therefore to upgrade the server's Ruby. For version 0.1.0-alpha.1 of the SDK, she needs Ruby 3.1 or newer.